**Financial and Commercial Diligence Compared in dd-checklist**

The dd-checklist skill in Anthropic's anthropics/financial-services repository (private-equity plugin) lists Financial and Commercial as its first two due diligence workstreams. Financial has seven items and Commercial has six. The rows below follow each list in order and are not matched pairs.

| Financial | Commercial |
|---|---|
| Quality of earnings (QoE): revenue and EBITDA adjustments | Market size and growth (TAM/SAM/SOM) |
| Working capital analysis, normalized vs. actual | Competitive positioning and market share |
| Debt and debt-like items | Customer analysis: concentration, retention, NPS |
| Capital expenditure, maintenance vs. growth | Pricing power and contract structure |
| Tax structure and exposure | Sales pipeline and backlog |
| Audit history and accounting policies | Go-to-market effectiveness |
| Pro forma adjustments (run-rate, synergies) | |

TAM, SAM and SOM are the total, serviceable and obtainable measures of market size, and NPS is net promoter score.

The two lists differ in subject: the Financial items examine the target's accounts, obligations and tax position, while the Commercial items examine its market, customers and sales. They are tracked in the same way. Every item gets a row with six columns, and the skill's own sample takes one row from each of these workstreams:

| Item | Workstream | Priority | Status | Owner | Notes |
|---|---|---|---|---|---|
| QoE report | Financial | P0 | Pending | | |
| Customer interviews | Commercial | P0 | In Progress | | 3 of 10 complete |

The status options that the skill defines run Not Started → Requested → Received → In Review → Complete → Red Flag.